Prerequisites for calling the API on self-hosted Claude Managed Agents come to three items. The first is a running server, which you can start with the quickstart stack or deploy on Kubernetes. The second is access to that server: when another person runs it, ask for its address and for the way to authenticate, which may be single sign-on. The third is the `ant` CLI, installed at its latest version.